A correct answer at about a tenth of Claude Sonnet 5.5's cost, or about a twentieth of Claude Opus 5.5's, was what one model delivered on GPQA Diamond in Anthropic's measurements. Its accuracy was lower: 85% at its default `medium` effort, against 91% for each of those two models. That profile fits work on Claude Platform that comes in high volume, is sensitive to latency, and produces outputs you can check. The model in question is Claude Haiku 5.5.